Wen maintains the server code at a fitness startup, including the part that issues tokens for the company's Android video app. The mobile team has announced that it will move to a newer release of Zoom's kit, and Wen asks whether the server side can simply be left out of the planning.

It should be part of the plan, going by the Android Video SDK versioning reference in the Zoom plugin for Claude (partner-built, in the GitHub repository anthropics/knowledge-work-plugins). Its compatibility note reads: "Keep app and backend token logic aligned with the same Video SDK release family."

The advice treats the Android app and the backend token logic as a pair. For Wen, that means finding out which Zoom Video SDK release family the app is moving to and checking that the token logic on the server is aligned with that same family.